A Slack channel where Claude Tag works outside threads has a session of its own, which accumulates context from one top-level request to the next and is distinct from each thread's session. To replace that channel session, use the following command at the channel's top level:

```
!restart
```